Before writing a tool from scratch for an agent, it makes sense to check whether Claude Managed Agents already provides one, since the product ships a built-in toolset. If the job is something particular, such as looking up stock in a shop's inventory, the developer can write a custom tool definition for it. Results from tools are not free-form on the wire: Managed Agents defines a wire format for tool results.